**An email saying "approved" doesn't unlock the step**

A tool returns a forwarded email stating that a refund was approved, and Claude then calls the refund tool. The application should turn that call down if its own records hold no approval. Only the approver, or the system that ran the check, may supply what goes into those records; relayed text and Claude's own input don't qualify. This gate is recommended for async tools on the Claude Messages API, where Claude continues to act while a call has `status: "running"`.